**Q: How accurate does Rocket Money expect its Rowan agent to be? Is "mostly right" acceptable for them?**

No, the target Rocket Money set was stricter than that. Aaron Dignan, the company's VP of Product & AI, put it this way: "We're in finance. Our bar for accuracy needs to be 100%." Rowan, Rocket Money's financial agent built on Claude, moves real money on behalf of users, and an agent in that position has to be right every time. That requirement shaped how the team built Rowan. The 100% figure is Dignan's statement of the bar the team aims for.